Tiering a lesson for students below, at and above grade level requires having the lesson in hand, and teachers supply it in different ways. One already shared in the chat gets used without a repeat request (Scenario A). An upload gets read first, and an unreadable one prompts an honest request to share it again instead of invented content (Scenario B). A link gets fetched, with pasting or uploading as the fallback when fetching fails (Scenario B2). With no lesson at all, a clarifying question from the subject file comes first (Scenario C). These instructions to Claude make up Step 1 of k12-lesson-differentiation, a skill in anthropics/k12-teacher-skills.